A developer working on a fitness-coaching platform for gyms saves a new permission in the Claude Console and immediately starts a test connection. The authorization server answers `invalid_scope`, even though the Console shows the setting as saved.

Timing can explain this. His product uses Linked billing, the beta feature that lets customers pay for Claude API usage through their own Claude organization. A saved change to the OAuth app's settings can take a few minutes to reach `auth.claude.com`, Anthropic's authorization server. A pushed authorization request sent just after a scope change, before the change arrives, is refused with `invalid_scope`, and he can wait and send it again.

The same delay applies to the app's saved changes generally, so he should let a few minutes pass after the last edit before linking a gym.